**`issuer_url` for v2.0 Entra tokens and the Token issuer selector**

`issuer_url` on an Anthropic federation issuer must match the `iss` claim of the presented token exactly. For Azure Kubernetes Service (AKS) workloads that receive v2.0 Microsoft Entra tokens, it is:

```json
"issuer_url": "https://login.microsoftonline.com/<TENANT_ID>/v2.0"
```

In the Claude Console's **Connect workload** wizard, this corresponds to choosing **v2.0 (login.microsoftonline.com)** in the **Token issuer** selector. The selector starts on v1, a default meant for tenants whose existing app registrations emit v1.0 tokens, so it has to be changed for v2.0.